**Q: I'm building a dashboard on Claude Platform on AWS that streams a Managed Agents session's events and shows its threads. Does each of those endpoints need its own IAM permission?**

No. One action, `aws-external-anthropic:GetSession`, authorizes every read beneath a session. It covers these routes:

- `GET /v1/sessions/{id}/events` and `GET /v1/sessions/{id}/events/stream`
- `GET /v1/sessions/{id}/resources` and `GET /v1/sessions/{id}/resources/{id}`
- `GET /v1/sessions/{id}/threads` and `GET /v1/sessions/{id}/threads/{id}`
- `GET /v1/sessions/{id}/threads/{id}/events` and `GET /v1/sessions/{id}/threads/{id}/stream`

Streaming has no special action, so a principal holding `GetSession` can open both stream routes. In AWS CloudTrail, all eight of these reads are logged as Data events.